**reg-feed-watcher does not read everything in full**

`reg-feed-watcher`, a skill in the regulatory-legal plugin of Anthropic's claude-for-legal repository, does not read every feed item from start to finish. Its work is to classify items into materiality tiers and to enrich them, meaning that items above the FYI tier get a one-line summary, a relevance hook, a link and any applicable date. Deep reading is kept for the items that survive the materiality filter.